A tool built in Claude can have a separate icon and a separate window on a Mac or Windows computer, rather than opening inside Claude. Such an app can be passed along to other people, and it cannot interact with the computer until the user grants permission, with the extent of that permission left to the user. This behavior comes from installing a Claude artifact through "Install as app," the beta feature Anthropic introduced on November 24, 2026.